A tool that Claude requests on Amazon Bedrock can succeed or fail, and either outcome gets reported back as a `toolResult` part with a status of success or error. The Claude Academy Bedrock course handles both cases gracefully in Python by wrapping the tool execution, `run_tool`, in a try block: successful output is converted with `json.dumps`, and a failure contributes its error text. This error handling lives in the course's `run_tools()` helper.